A fitness studio franchise is getting an internal form through which managers request Claude's tools for their Slack channels and suggest wording for the guidance. The developer has been discovering what is allowed by submitting requests and seeing which ones fail.

Trial and error isn't needed. The toolsets are Claude Tag Bundles, named sets of access with optional instructions, and they are governed by defined rules and limits in three areas:

- **Attachment rules** concern attaching a Bundle to a Slack channel or workspace.
- **Text rules** matter because new instruction text must follow the rules for Bundle instructions.
- **Bundles that can't be changed** through the API have their contents edited in claude.ai.

Looking up the Claude Tag Bundle rules and limits lets the form check a request in each area before it calls the Claude Tag API, which is in beta for Claude Enterprise organizations only.